**I put `skillScanningEnabled` in our MDM profile, but some Claude Desktop machines don't seem to pick it up. What am I missing?**

Check what manages those machines. In Claude Desktop on third-party (3P), a device managed by the Enterprise Admin Console or by a bootstrap server ignores the MDM profile's value for this setting.

To turn on skill scanning, which checks user-added skills and uploaded plugins for malicious content, set `skillScanningEnabled` to `true` in the MDM profile, or in the bootstrap response if a bootstrap server manages the device. Console-managed devices use the console's **Skill and plugin security scanning** switch instead. The change applies at the app's next configuration check, and no relaunch is required.